**The file layout of the Zoom plugin for Claude**

The partner-built Zoom plugin lives in the `partner-built/zoom-plugin` directory of the GitHub repository anthropics/knowledge-work-plugins. It is a Claude plugin for planning, building and debugging Zoom integrations. Its changelog lists changes under the heading "Unreleased", and several of them explain why the plugin's files are arranged as they are.

The first entry records that the repository was aligned with the current Claude plugin structure. Three paths anchor that structure: `.claude-plugin/plugin.json`, `skills/` and `.mcp.json`. The plugin's README assigns each one a role. The file `.claude-plugin/plugin.json` is the plugin manifest, `skills/` holds the skills that implement the slash workflows, and `.mcp.json` defines the bundled Zoom MCP connectors.

A separate entry concerns the workflows. They had been command-style, and the changelog says they were converted into `SKILL.md`-based workflows under `skills/`. The README's workflow table shows the resulting pattern, in which a slash workflow links to a `SKILL.md` file in its own folder. The `/start` workflow, which routes a Zoom app idea to the right product and build path, points to `skills/start/SKILL.md`. The `/debug-zoom` workflow points to `skills/debug-zoom/SKILL.md`.

Two further entries concern the MCP servers that ship with the plugin. The configuration for the main Zoom MCP server was bundled in `.mcp.json`, and the Whiteboard MCP server was removed from the bundled plugin surface. Both changes sit under "Unreleased", as do the structural alignment and the workflow conversion.